`VideoProcessor` is a class in the Zoom Video SDK for Web that lets an app intercept and modify video frames for custom effects. The Zoom plugin's video-sdk/web skill shows a subclass in a file named `video-processor-worker.js`. It implements `processFrame(input, output)`, copies the input onto the output's 2D context with `drawImage`, writes a text overlay and returns `true`.

```javascript
// video-processor-worker.js
class MyVideoProcessor extends VideoProcessor {
  processFrame(input, output) {
    const ctx = output.getContext('2d');
    ctx.drawImage(input, 0, 0);
    
    // Add overlay
    ctx.fillStyle = 'white';
    ctx.font = '24px Arial';
    ctx.fillText('Live', 20, 40);
    
    return true;
  }
}
```